At an online education company, a developer tries to add a plugin to a Bundle for the course authors' Slack channel. The `400` response puzzles her, because she doesn't believe the company has turned on its own encryption keys:

```text
{field}: entries cannot be added through this API for an organization that may use customer-managed encryption keys
```

Here `{field}` varies with the request. The Claude Tag API (beta, Claude Enterprise organizations only) labels this `cmek_not_ruled_out`. It applies when the organization uses customer-managed encryption keys (CMEK), is approved for CMEK, or has a setup in which Anthropic can't rule CMEK out. Approval alone is enough to get the code.

The refused changes match those for `cmek_operation_unsupported`: adding repositories or plugins, and adding or updating credentials or domain entries. Her next step is to ask the Anthropic account team what the organization can change.